**Writing a reusable `call_claude()` helper in Python. What does a thorough try/except skeleton look like?**

With the Anthropic Python SDK, wrap `client.messages.create(...)` in seven `except` clauses. They run from `BadRequestError` through `AuthenticationError`, `PermissionDeniedError`, `NotFoundError` and `RateLimitError`, then `APIStatusError`, and finish with `APIConnectionError`. The first five each name one specific failure, `APIStatusError` lets you branch on the status code, and the last one covers network trouble.

```python
import anthropic

client = anthropic.Anthropic()

try:
    response = client.messages.create(...)
except anthropic.BadRequestError as e:
    print(f"Bad request: {e.message}")
except anthropic.AuthenticationError:
    print("Invalid API key")
except anthropic.PermissionDeniedError:
    print("API key lacks required permissions")
except anthropic.NotFoundError:
    print("Invalid model or endpoint")
except anthropic.RateLimitError:
    print("Rate limited")
except anthropic.APIStatusError as e:
    print(f"API error ({e.status_code}): {e.message}")
except anthropic.APIConnectionError:
    print("Network error")
```